**Q: Our company has its own step-by-step process for reviews and releases. Is there a recommended way to capture a whole process as a skill in a Claude Code plugin?**

There is. The component-patterns reference in the plugin-structure skill of Anthropic's plugin-dev plugin describes workflow-based skill organization, where each skill covers a complete workflow. It recommends the pattern for multi-step processes, company-specific workflows and process automation.

Three example skills appear under `skills/`, each with a `SKILL.md`:

- `code-review-workflow/` has `checklist.md` and `standards.md` in `references/`.
- `deployment-workflow/` has `pre-deploy.sh` and `post-deploy.sh` in `scripts/`.
- `testing-workflow/` has `test-structure.md` in `examples/`.

For your case, the first two examples correspond most closely to a review process and a release process.